**Q: I expected an `archived: true/false` flag on Claude API service accounts but can't find one. How do I check whether an account is archived?**

The `ServiceAccount` object has no such boolean field. Look at `archived_at` instead. It is either a date-time string or null, and if it is set, the service account is archived. A set value looks like this:

```json
{
  "archived_at": "2019-12-27T18:11:19.117Z"
}
```

Your check is therefore whether `archived_at` is non-null. The companion field `archived_by_actor_id`, also a string or null, holds the tagged ID (`user_` or `svac_`) of the actor that archived the account. Both fields are part of the object returned by Create Service Account (`POST /v1/organizations/service_accounts`).